A CI reviewer that decides whether a pull request may pass has to evaluate that pull request by itself. Conclusions or context left over from earlier reviews would influence a verdict that ought to stand alone. When a Claude Agent SDK job judges each unit of work independently like this, the Claude Cookbook's scheduled reviewer recipe advises against resuming and points to a fresh session per invocation.